**A `ClassCastException` when reading stop details on a beta message (Java)**

After an upgrade to Anthropic Java SDK 3.27.0, a library compiled against an older release can throw `ClassCastException` when it calls `stopDetails()` on a beta message. Rebuilding that library is the fix. The cause is a change released on 2026-12-22: `stop_details` in the beta types became a union of several possible types, so a refusal's fields should be read only after a type check. The union that the method now returns is named `BetaStopDetails`.